Eighteen months into replacing its finance system, a retailer's program manager is asked by the board why progress has stopped. The budget is there and so are the consultants, yet each change uncovers dependencies nobody knew about. Tessera AI, a Claude-powered product on the Claude Marketplace, offers a diagnosis in its listing: most ERP and data transformations stall because no one fully understands the systems being changed. ERP stands for enterprise resource planning, the kind of core business software the retailer is replacing. This is Tessera's argument, and it shapes the product. Tessera says its AI agents begin by mapping the code, configuration and data across the whole estate, and then plan and carry out the migration work. For the program manager, the pitch points at understanding as the missing piece.